To send a request about Zoom tasks, or to confirm how an endpoint is officially defined, a developer needs two addresses. Requests go to paths under `https://api.zoom.us/v2`. The official definitions come from the OpenAPI JSON published on the Zoom API Hub at https://developers.zoom.us/api-hub/tasks/methods/endpoints.json. The partner-built Zoom plugin in the anthropics/knowledge-work-plugins repository records these as the base URL and the canonical OpenAPI document of the Zoom Tasks API.